**How does Spotify's VP of Engineering actually lay out Claude Code on his machine?**

Niklas Gustavsson, Chief Architect and VP of Engineering at Spotify, called his Claude Code use "fairly vanilla" in an Office Hours interview with Boris Cherny. He said he runs it in a bunch of Max sessions in a terminal and usually has agents running in the background while he works. Asked how many tabs, he answered anything between 5 and 10, plus some panes, because he likes having a terminal where he can look at diffs (views of changed code). The overall arrangement, as he described it, is a matrix of Claude sessions and matching terminals across a set of work trees.